adesso SE is a Select-tier service partner on the Claude Marketplace. It describes itself as one of Germany's largest IT service providers, employing more than 11,300 people across the DACH region and Europe. As an Anthropic partner, adesso says it combines 25+ years of industry expertise with agentic software engineering built on Claude.